Enterprise Frontier Safeguards (EFS), Anthropic's beta Zero Data Retention offering, supports the Claude Batch API only partly. Some organizations can't use the Batch API in an EFS workspace at all, and those that can are subject to limits. In either case, each request can be sent on its own through the Messages API instead of in a batch.